**A notice's deadline is not the case's deadline**

Anthropic can name a time by which it asks for an answer to a compliance review notice. That time does not guarantee how long a case stays open for a response, since the time to respond to a case can end earlier. Letting the notice's time pass does not alter anything on a case either. In the Claude API's beta Compliance API, List Review Notices reports this time in `respond_by`, where a null value means the notice has no deadline.